# Worked example: starting a Claude Code cloud session from the terminal

Priya has been working locally on a branch named `fix-export` and wants to continue in a cloud session, a Claude Code session that runs on cloud infrastructure and keeps going after she closes her laptop. She runs `claude --cloud` and meets two obstacles.

**First obstacle: `Unable to get organization UUID`.** Priya authenticates Claude Code with an API key. Both `claude --cloud` and `claude --teleport` require sign-in with a claude.ai account, so an API key doesn't work. A Console sign-in or stale stored account details would produce a similar failure. She signs in from her shell:

```bash
claude auth login
```

Had she been inside a running session, `/login` would have done the same job. She then retries the command.

**Second obstacle: a line starting with `Branch fix-export is not on GitHub`.** This time the session does start, but not from her branch. The line names the actual starting point, which is either a pushed commit from the branch's history or the repository's default branch. Her local-only commits and her uncommitted changes are absent from the session.

In Priya's case the cause is that she never pushed `fix-export`. The same line can appear when GitHub deleted a branch after its pull request merged.

She compares the named starting point with what the task requires. If that point contained everything needed, she could use the session as it is. Her task depends on three commits that exist only on her machine, so she pushes `fix-export` to GitHub and starts a new cloud session, which clones the branch.